**Design note: an internal page for users and RBAC groups**

We are building an admin page in Go with the Anthropic Go SDK (anthropic-sdk-go). It shows user activity beside the organization's RBAC (role-based access control) groups and lets an administrator create a group and add a member.

**Activity panel.** `client.Organization.Analytics` provides a `List` method for Summaries, Users, Apps.Chat.Projects, Connectors, Plugins, Skills and Artifacts. We need only Users for now: `client.Organization.Analytics.Users.List(ctx, query)`, where `query` is an `anthropic.OrganizationAnalyticsUserListParams`. That method issues GET /v1/organizations/analytics/users and returns `*pagination.PageCursor[anthropic.AnalyticsUserActivity]`. The other six also send a GET below `/v1/organizations/analytics/` and return a `PageCursor` page with an error, so a later panel can follow the same structure.

**Group panel.** `client.Organization.RBACGroups.List`, given `anthropic.OrganizationRBACGroupListParams`, fills the panel through GET /v1/organizations/rbac_groups and returns `*pagination.PageCursor[anthropic.RBACGroup]`. When someone selects a group, its ID goes to `client.Organization.RBACGroups.Members.List` along with `anthropic.OrganizationRBACGroupMemberListParams`. That call reads /v1/organizations/rbac_groups/{rbac_group_id}/members with GET and returns `*pagination.PageCursor[anthropic.RBACGroupMember]`.

**Write actions.** Each of the two forms POSTs to the path that its panel reads. The create form calls `client.Organization.RBACGroups.New` with `anthropic.OrganizationRBACGroupNewParams` and receives an `*anthropic.RBACGroup`. The add-member form calls `client.Organization.RBACGroups.Members.Add` with the group ID and `anthropic.OrganizationRBACGroupMemberAddParams`, and receives an `*anthropic.RBACGroupMember`.

**Consequence for the code.** All three reads return `*pagination.PageCursor[T]` with a different item type `T`, so the rendering layer handles pages. Both writes return a pointer to a single object of the type that the matching list contains.